### Surely `agent.custom_tool_use` covers every tool call?

*I've built one handler for that event type in my Claude Managed Agents TypeScript client and assumed built-in tools would pass through it too.*

They have event types of their own: built-in calls arrive as `agent.tool_use` and MCP calls as `agent.mcp_tool_use`. Add a branch to your `switch (event.type)` that sends a `user.tool_confirmation` when such a call is paused with `evaluated_permission === "ask"`:

```typescript
case "agent.tool_use":
case "agent.mcp_tool_use":
  if (event.evaluated_permission === "ask") {
    await client.beta.sessions.events.send(session.id, {
      events: [{
        type: "user.tool_confirmation",
        tool_use_id: event.id,
        result: (await approve(event)) ? "allow" : "deny",
      }],
    });
  }
  break;
```

You write `approve()`: ask a person or apply your own rule. Answer `deny` when the run is unattended, and never answer `allow` to every paused call.